`new AnthropicBedrock()`, called with no arguments, creates a client for the Anthropic SDK for AWS Bedrock (`@anthropic-ai/bedrock-sdk`, for TypeScript and JavaScript) that relies on AWS credentials configured elsewhere. It assumes they are set up in a way the AWS Node SDK recognises. Typically that means a shared `~/.aws/credentials` file, or the two environment variables `AWS_ACCESS_KEY_ID` and `AWS_SECRET_ACCESS_KEY`.

```js
import { AnthropicBedrock } from '@anthropic-ai/bedrock-sdk';

const client = new AnthropicBedrock();
```